Keeping the Video SDK Secret out of the browser means the session token, a JWT, has to be signed on the server with that secret and never in frontend code. The user's identity should be validated before a token is generated, the token should carry an appropriate expiration (typically 1-2 hours), and production deployments should use HTTPS. These make up the five security best practices for the Zoom Video SDK UI Toolkit in the pre-built video UI guide of the partner-built Zoom plugin for Claude.